Costs, failure-mode rates, attenuation factors and precedent effect sizes are among the numbers pulled from a clinical trial forecast report for checking. Placebo rates and attrition, prior-phase results, facts about trial design, and regulatory rules and timelines complete the list. The condition is that the fact carries a recommendation or an estimate. This list of quantitative facts appears in the claim-extraction prompt of Clinical Trial Forecast, a skill in Anthropic's anthropics/life-sciences GitHub repository.